**Requests that lead to hook-development**

Nine Claude Code hook event names can bring one plugin-dev skill into play when a user mentions them: Notification, PreCompact, UserPromptSubmit, SessionEnd, SessionStart, SubagentStop, Stop, PostToolUse and PreToolUse. The same skill is intended for users who ask to block dangerous commands, set up event-driven automation, use `${CLAUDE_PLUGIN_ROOT}`, implement prompt-based hooks, validate tool use, add a PreToolUse, PostToolUse or Stop hook, or simply create a hook. That skill is hook-development, in the anthropics/claude-plugins-official repository.